**Our verifier caps how long an agent token may live. Which timestamp should the cap start from once self-hosted Claude Managed Agents is upgraded from 0.17.0?**

Start from `iat`. After an upgrade from 0.17.0 or earlier, agent tokens carry an additional `nbf` claim whose value is 15 seconds earlier than `iat`, so a lifetime measured from `nbf` comes out 15 seconds longer than one measured from `iat`.

Keep `nbf` optional in your verifier for as long as a rollback is possible. The old release doesn't put that claim in its tokens, so a service that requires it would reject tokens issued after you roll back.